"Same prices, same thinking and tool choice settings, so the instructions can stay too." That was the reasoning of a developer moving a recipe scaling app from Claude Opus 5.5 to Claude Opus 5.6. The first part is right: prices match, and those settings carry over. The conclusion is not.

Reviewing your prompts is on the Claude Opus 5.6 migration checklist for every starting model, and Claude Opus 5.5 gets no exemption. Anthropic's "Prompting Claude Opus 5.6" page describes what to change in prompts, so the developer reads the app's cooking instructions against it.

One caution applies when the review leads to edits. A migration change to the Messages API `system` or `tools` field should be applied in new conversations. Applying it to a conversation already running might require dropping the failing blocks, so the revised instructions go to fresh recipe sessions.